**Reserved-name refusals for marketplace names that need shell quoting**

Claude Code won't add a plugin marketplace whose name spells a reserved name in a different way, and the wording of the refusal depends on the name. An ordinary case such as `claude.code.plugins` is quoted in the error. For a name that would need shell quoting, the add-time message instead becomes `This marketplace's name is another spelling of "<reserved>", a reserved marketplace name. It is not exactly the reserved name it appears to be.`